**Q: I'm poking around the commerce-agents examples. What do the retail and travel ones actually show off?**

Each example in Anthropic's commerce-agents repository has a storefront for the shopping agent and a portal for the merchant agent, and every company in them is fictional.

The `examples/retail/` vertical is ACME. Its storefront shows search, comparison, plans, cart, checkout and memory over the built-in components. Its portal shows a digest, staged restocks and listing fixes, and an analysis delegate over a SQL view.

ACME Travel lives in `examples/travel/`. On the storefront it demonstrates date-bound inventory and a `present_itinerary` extension, while the portal has an occupancy calendar and date-window rate moves.